**Timing a second connector request around a launch**

*Q: We're putting dates on a launch plan, and I hit a snag. A change to our OAuth app kicked off a review, which wiped out the request we'd filed for our connector's "Continue with Claude" dialog box. Can I file again this afternoon, or is there something to wait for?*

Wait for the app's review to end, and then request the connector review again. In your plan, the new request belongs after that milestone. The cancellation is expected in sign-up from your connector, a beta feature of signing in with Claude: an app change that starts a review cancels an open connector request and sends its connectors back to **Test link only** or **Not approved**.